Dropping one Claude model tier to save money involves more than a new model name. Models differ in the parameters they accept and in their supported effort range, and some tiers have no `effort` support at all. Code written for the current model can therefore send something the cheaper one refuses. The safeguard is to confirm the target's supported parameters and effort levels ahead of the move, with particular attention to the `thinking` configuration in the current requests.